A developer's assistant can now perform dozens of actions, and describing all of them at the start of every chat takes up more space each month. Vapi handles a larger set in Composer, its Claude-powered agent for building voice agents. Composer runs on more than 10 skills and a catalog of 100+ tools. Skills are folders of instructions, scripts and resources that let Claude specialize in particular tasks. Claude reaches the tool catalog through tool search rather than loading every definition upfront, so only the tools relevant to the current turn flow into context. Context space had been a problem for Vapi before: Dev Seth said the system prompt in Composer's first version consumed more than 50 percent of the context window before any user message came in.